`apply_flag_settings` is an Agent SDK control request, and the Claude Code settings key `ultracode` is one that it accepts. `ultracode` is a Boolean: with it on, Claude plans a workflow for each substantive task instead of waiting to be asked. The usual conditions still matter, because Claude plans workflows only when dynamic workflows are enabled for you and your model supports `xhigh` effort.